The Oracle AI Data Platform Workbench Engineer Agent, a Claude Code plugin made by Oracle, runs the lifecycle of the Spark/Delta lakehouse in Oracle AI Data Platform (AIDP) Workbench. Its listing names three groups of operations under that heading. The first group is the statements `CREATE`, `INSERT`, `UPDATE`, `DELETE` and `MERGE`. The second is `OPTIMIZE` and `VACUUM`, and the third is time-travel.